**Twenty turns into a support chat, our backend learns the customer is on the enterprise plan. What's the cleanest way to tell Claude, using the Messages API, so it counts as an operator instruction and my cached prompt survives?**

Use a mid-conversation system message: a message with `role` `"system"` that you append to `messages` at the point where the instruction starts to apply.

```json
{
  "role": "system",
  "content": [
    {"type": "text", "text": "This customer is on the enterprise plan. Offer priority escalation."}
  ]
}
```

Everything before it stays unchanged, so the next request still reads that prefix from the prompt cache. The text is applied as a system instruction rather than as ordinary user text. This works on supported models such as `claude-opus-5-6` and `claude-sonnet-5-6`.